Logic that matches a word like "Outlining" in Claude's streamed status lines, or expects exactly five lines for a five-step plan, can break. The phrasing may differ, more or fewer lines may arrive, and even the language may change. For that reason an application should avoid parsing thinking titles, the beta Claude Messages API feature that produces these lines, and should simply display the latest one.